# Troubleshooting: 400 error from a computer use request after a model change

**Symptom.** An integration with the computer use tool, which gives Claude screenshot, mouse, and keyboard control of a desktop, worked on Claude Opus 4.6. After the model was switched to Claude Opus 5.5 on the Claude API, requests fail with a 400 error.

**Cause.** The request still declares an earlier tool version. Claude Opus 4.6 supports computer use only through `computer_20251124`, so the integration was built on that version. Claude Opus 5.5 on the Claude API is one of the models that accept nothing but the `computer_toolset_20260801` toolset, and it rejects earlier versions such as `computer_20251124` and `computer_20250124` with a 400.

**Fix.** Replace the old tool entry in `tools` with the toolset:

```json
{"type": "computer_toolset_20260801"}
```

A request that uses the toolset needs no beta header. The toolset bundles 17 member tools, including `screenshot`, `zoom`, `type`, and `left_click`, and this one entry enables them.

**Check the handler too.** Under the toolset, each `tool_use` block names a member tool in `name` and includes `"toolset_name": "computer"`. Several blocks often come in one turn (a batch action), so the code must process all of them.

**The reverse mistake.** Four models cannot use the toolset, because `computer_20251124` is their only route to computer use:

| Model | Tool version | Beta header needed |
|---|---|---|
| Claude Opus 4.7 | `computer_20251124` | Yes |
| Claude Opus 4.6 | `computer_20251124` | Yes |
| Claude Sonnet 4.6 | `computer_20251124` | Yes |
| Claude Opus 4.5 | `computer_20251124` | Yes |

The beta headers for the earlier tool versions are `computer-use-2025-11-24` and `computer-use-2025-01-24`.